The `anthropic` gem is the Anthropic Ruby SDK for the Claude API. In a new project directory, `bundle init` comes first and `bundle add anthropic` then adds the gem. Ruby code loads the library with `require "anthropic"`. The quickstart script, `quickstart.rb`, is started through `bundle exec`.

```bash
mkdir claude-quickstart && cd claude-quickstart
bundle init
bundle add anthropic
# after creating quickstart.rb:
bundle exec ruby quickstart.rb
```